An IT administrator at a furniture manufacturer has created a Microsoft Foundry resource in Azure. She wants the desktop app on staff laptops to use its Claude models, but she can't find where to paste the full endpoint address.

Claude Desktop on 3P, which is Claude Desktop configured for a third-party inference provider, builds that address itself. She sets `inferenceProvider` to `foundry` and puts only the resource's name in `inferenceFoundryResource`, a string key available since version 1.2581.0. In the app's configuration window the field is labeled **Azure AI Foundry resource name**. With a value such as `your-foundry-resource`, the app constructs the endpoint as `<resource-name>.services.ai.azure.com`.

If she later routes traffic through her own gateway with `inferenceFoundryBaseUrl`, she must keep `inferenceFoundryResource`. It remains required, and it should name the resource that sits behind the gateway.